`zoom_rooms:write:digital_signage_library_contents:admin` (or `:master`) is the granular OAuth scope that the Zoom plugin's scopes reference gives for modifying Zoom Rooms Digital Signage content items. It is listed for adding a digital signage URL, adding a digital signage image or video, updating a Digital Signage image or video file, updating a content item's attributes and deleting a content item.

```
zoom_rooms:write:digital_signage_library_contents:admin
zoom_rooms:write:digital_signage_library_contents:master
```